`{"type": "mcp_toolset", "mcp_server_name": "google-calendar-mcp"}` is a complete toolset for the MCP connector, a beta feature of the Claude Messages API. Placed in the request's `tools` array, it enables all tools from the Model Context Protocol (MCP) server named `google-calendar-mcp` with default configuration. Because it has no `default_config` or `configs`, the system defaults apply to each tool: `enabled` is `true` and `defer_loading` is `false`. The request's `mcp_servers` array must define a server with that same name.